Which comes first when a Python program starts a turn with a managed agent, listening or asking? Listening does. The program opens the stream of session events, sends the user message second, and only then loops over what arrives, choosing an action from each `event.type`.

```python
with client.beta.sessions.events.stream(session_id) as stream:
    send_message("Deploy main to staging.")
    for event in stream:
        print(event.type)
```

`send_message` stands for a helper that sends a `user.message` event with `client.beta.sessions.events.send`. The call that opens the stream in Claude Managed Agents (beta) is `client.beta.sessions.events.stream`.